A procurement lead at a manufacturer has a spending commitment with Microsoft for Azure. A product team has asked to build with Claude, Anthropic's AI models, and she wants to know whether that spending would count against what the company has already committed or sit outside it.

The answer depends on where Claude is used and on having the commitment in the first place. Claude models in Microsoft Foundry are eligible for the Microsoft Azure Consumption Commitment, abbreviated MACC. For customers with a Microsoft Azure commitment, Claude usage in Microsoft Foundry counts toward their MACC. Since her company holds such a commitment, the team's usage through Microsoft Foundry would count toward it, and it would appear on the Azure invoice. Anthropic presents this eligibility under the heading of unified procurement.